**No Move to Claude option in my Claude Design project yet. Why?**

It may not have reached you yet. As of Anthropic's December 1, 2026 changelog entry, Move to Claude, the option that brings a project from the standalone Claude Design site (claude.ai/design) into Claude, was rolling out to paid plans in stages. Its arrival has a side effect to plan for: design systems that have already moved become read-only on the standalone site once Move to Claude reaches your organization. A project's owner can also download the project as a ZIP, and the standalone site closes on December 14, 2026.